`list()` and `retrieve()` are the Python SDK's two read methods for Claude Tag Bundles, the named sets of access for Claude in Slack. `list()` returns the organization's Bundles, and `retrieve()` takes a `capp_` ID and returns one Bundle:

```python
client = anthropic.Anthropic()

bundles = client.beta.organization.claude_tag.bundles.list()
bundle = client.beta.organization.claude_tag.bundles.retrieve(
    "capp_011CZkZjLP1cWxj5EtMmdgbq"
)
```

Every listed Bundle has `type` set to `"bundle"`, along with `id`, `display_name`, `description`, `instructions`, `created_at` and `updated_at`. Both methods are part of the Claude Tag API, a beta for Claude Enterprise organizations only.